**Why a Claude Science connector call can be missed**

Long code can hide a connector call from anyone auditing Claude Science sessions through the Claude Enterprise Compliance API. The default 10,000-byte cap may end the input before the call appears, so request the server maximum:

```bash
curl --fail-with-body -sS -G \
  "https://api.anthropic.com/v1/compliance/apps/sessions/local/clls_01HxKpLmNoPqRsTuVwXyZaBc/messages" \
  -H "x-api-key: $ANTHROPIC_COMPLIANCE_ACCESS_KEY" \
  -H "anthropic-version: 2026-10-21" \
  --data-urlencode "tool_use_input_max_bytes=-1"
```

Then parse each `input` string and look for code such as `host.mcp("<server>", "<tool>", ...)`. Connector output reaches the `tool_result` only if printed. Connectors (MCP servers) are never separately named tools here, because Claude Science invokes them from code run by `repl`.